At least two-thirds of the AI-assisted production coding at Datadog was driven by a single tool, as reported in a claude.com article dated July 21, 2026. The base for that share was broad, because all of the company's engineers were using AI coding tools for production code. The tool holding that share of at least two-thirds was Claude Code.